**A customer is closing their account with us. Do I loop over their Claude connection IDs and revoke each one?**

One request can do it. The revocation endpoint of Claude Platform OAuth (in beta, and possibly not suitable for production use), `https://auth.claude.com/v1/oauth/revoke`, accepts `user_profile_id`. That's the `uprof_` ID of the user profile that represents the customer in your organization, and sending it ends every connection your app has on that profile.

`connection_id` is the narrower tool: give it an `ocon_` ID such as `ocon_01HV9Z`, and only that single connection of your app ends. Choose by how much you mean to end, and send just one of the two, alongside your client authentication parameters.